Links that say "click here", images with no description and confusing sign-up steps keep turning up on the public library web pages that Devon edits. He wants a second pass on whether readers can actually use the material.

One skill in the Content Writer Skills - Automations.app plugin for Claude addresses this: `content-accessibility-review`. According to the plugin's listing, it reviews written and visual content for accessible wording, headings, descriptive links, equivalent text and understandable instructions. Devon's vague links fall under descriptive links, his undescribed images under equivalent text, and the sign-up steps under understandable instructions.

The skill has a stated limit: it does its review without claiming formal compliance. Devon can use it to review the pages, but its result is not a declaration that they formally comply with anything. He gets it by adding the plugin from the Claude marketplace.